The scope of the key decides whether a raw HTTP request to the Claude API has to identify a workspace. When the key sent in `x-api-key` covers the whole organization, the request must also carry a workspace ID of the form `wrkspc_...`. That ID goes in `anthropic-workspace-id`:

```bash
-H "x-api-key: $ANTHROPIC_API_KEY" \
-H "anthropic-workspace-id: wrkspc_..."
```

The rule applies to calls such as those to `/v1/messages`. It does not extend to the Admin API, whose requests refuse the workspace header and so must be sent without it.